From a terminal, one AWS CLI call replaces the KMS console wizard when you need a key for CMEK (customer-managed encryption keys) on Claude Platform on AWS. Run it against the AWS account that hosts your organization, with your key policy already saved as `key-policy.json` and `<REGION>` filled in:

```bash
aws kms create-key \
  --region <REGION> \
  --description "Anthropic CMEK" \
  --key-usage ENCRYPT_DECRYPT \
  --policy file://key-policy.json
```

One value in the result has to be handed on to whoever adds the key in Claude: the key's ARN, which `aws kms create-key` returns as `KeyMetadata.Arn`.